**Loud refusal or quiet overspend: which is more dangerous?**

The quiet one. A refused request halts work and gets fixed, whereas a request that succeeds at a higher cost can pass through a whole cost search unseen. Both outcomes came from old thinking configurations on the Claude API. Probes confirmed that all current models refused a dated budget-tokens shape at the field level, which held up every comparison until someone rewrote it. The version that raised spending with no error was the period-correct legacy thinking form, which is accepted everywhere.